**Cloudinary connector (Claude marketplace)**

Cloudinary has a connector listed in the Claude marketplace at claude.com/marketplace/plugins/cloudinary-connector. The listing's tagline reads "Manage, transform and deliver your images & videos." The page carries an "Add to Claude" button, which is how the connector can be added to Claude. Below the tagline, the listing describes Cloudinary's MCP (Model Context Protocol) servers for media assets and names the tools that come with them.